A ferry operator's Java service has to answer one question per Slack channel: is Claude on here, and what does it do around guests? It currently gets `null` for many channels and guesses.

The Claude Tag API (beta; available to Claude Enterprise organizations only) can resolve this itself. Settings flow from the organization's Slack defaults to the workspace to the channel, and every `GET` request that returns channels or workspaces accepts `include_inherited=true`. The response's `settings` then hold the values that apply after inheritance, so `enabled` and `guest_policy` are never `null`. In Java and PHP the parameter is `includeInherited`; in C# and Go it's `IncludeInherited`.

One failure deserves a retry. When the parameter is `true` and the API can't read one of the levels, it returns `503`, and the service should send the request again.